On the usage dashboard that Sofia built for her team's coding agent, one row looks broken: a message with zero input tokens and zero output tokens. It shows up right after the agent condenses its history.

The row is the compaction response. Her agent runs on the Anthropic TypeScript SDK's tool runner with the `compact-2026-09-04` beta, and the runner yields the result of `compactBeforeNextTurn()` like any other message. Its `stop_reason` is `'compaction'`, and the summary text sits in the `content` of its first content block. The top-level `usage.input_tokens` and `usage.output_tokens` are 0, so Sofia has to read what the compaction cost from `usage.iterations`.

```ts
for await (const message of runner) {
  if (message.stop_reason === 'compaction') {
    console.log(message.content[0], message.usage.iterations);
  }
}
```

This extra message does not count towards the runner's `max_iterations` limit.